`include_archived` decides whether soft-deleted resources appear when listing Workload Identity Federation (WIF) service accounts, federation issuers or federation rules through the Claude Admin API. Without it, list responses leave archived resources out, which is the default behavior. Passing `include_archived=true` on the list request brings those archived service accounts, issuers or rules into the response along with the live ones.